**The `active` status**

`active` is the status that restores a deleted server in the Model Context Protocol (MCP) Registry, which is currently in preview. Deleting a server only changes its status to `deleted`, through the `mcp-publisher status` command, and hides it from discovery. Since the metadata is never permanently removed, setting the status back to `active` undoes the deletion.